**I'm new to all this and just saw that Phished has a connector for Claude. Could I use it to build the content side, like simulation templates and landing pages, or is that not covered?**

That side is covered. The Phished connector for Claude includes four tools for creating simulation and branding content in a Phished tenant. A simulation template is made with create-simulation-template, and a landing page with create-landing-page. For branding, create-email-branding-template makes an email branding template. The fourth tool, create-button-response, makes a button response. All four appear in the tool list on Phished's page in the Claude Marketplace, and they act through the Phished MCP server, which connects Claude directly to your tenant.